**When a scheduled task needs the desktop app open**

A scheduled task that depends on files or tools on a member's own computer needs two things in order to run: the machine powered on and the Claude desktop app open. Most scheduled tasks, though, continue without any edits. Members also keep their session history, with locally run sessions remaining on that computer. This is what a Claude Enterprise organization can expect after turning on Chat and Cowork unified, the setting for the unified Claude experience.